# Decision guide: Claude Tag or your own Slack bot on the Claude API

A team that wants Claude in Slack can build a bot on the Claude API or use Claude Tag, Anthropic's hosted Slack app. The choice comes down to who builds and runs the supporting pieces.

**With a bot on the Claude API**, your team writes the software and hosts it. The bot calls the API with your key and holds its own Slack tokens. Its tools and memory are whatever you code into it.

**With Claude Tag**, those parts are taken care of:

| Concern | How Claude Tag handles it |
| :- | :- |
| Hosting | Every Slack thread gets a Claude Code session, under an agent identity of its own, in a sandbox Anthropic runs or in the environment your organization pins. |
| Credentials | An admin gives Claude connections to your tools. Agent Proxy attaches the credentials at the network boundary, outside the sandbox. |
| Customization | Custom instructions, channel memory (instructions Claude keeps for one channel) and routines come built in. |
| Governance and billing | Access controls and spend limits live in claude.ai admin settings, and usage is billed to the organization's usage balance. |

## Choosing

Build on the Claude API if your team wants to own the code, the hosting and the design of every tool and memory mechanism, and is prepared to manage an API key and Slack tokens.

Pick Claude Tag if you want to hand tasks to Claude in Slack threads without operating a service, and you prefer that an admin configure access and spending through settings.